Arjun set Claude Code working toward passing tests and went to a long meeting. On his return, almost nothing had happened: Claude was waiting for permission to run the test command.

He had used `/goal`, which sets a completion condition and keeps Claude taking turns until a model confirms it. A goal doesn't change the permission mode. Arjun's session was in Manual mode, where Claude still asks before tool calls that his settings don't already allow, and the test command was one of those.

To let goal turns run unattended, he runs `/goal` in auto mode, which approves tool calls within a turn. For a non-interactive run in one invocation, he can pass the mode as a flag:

```bash
claude -p "/goal all tests in test/auth pass" --permission-mode auto
```